Kwame administers software for a regional retail chain. The sales team is midway through a training course whose slides show two separate ways of working with Claude, and the trainer asks him to keep things as they were for that group. The finance director wonders whether the whole company could hold off too.

Both requests can be met. Unified Claude, which brings chat and Claude Cowork together, is on by default for eligible existing Claude Enterprise organizations whose admins had not turned it on or off. Admins can still turn it off, at either of two levels: for the organization or for a role.

To satisfy the trainer alone, Kwame would turn unified Claude off for the sales team's role. To follow the finance director's idea, he would turn it off for the organization as a whole.